**Q: We've used Fibery for a while and have plenty set up. If I add the Fibery plugin to Claude, can it rework what we have, or does it just start new things? And where does the building happen?**

A: It can do both, through the component called `fibery-architect`. According to the plugin's listing in the Claude marketplace, `fibery-architect` designs and builds a ready-to-run Fibery Space for any process, and it can also change a Space that the team already runs. The work happens directly in the connected Fibery workspace. Among the things it covers are databases and fields, links to existing databases, and workflows. A new Space can therefore be linked to databases that your team already has.